"How's it looking?" asks a manager, while the eval for a Claude-based insurance-claim summarizer is still running. Of 80 cases, 35 have finished, and their average sits above the baseline. The developer is tempted to reply that the new prompt wins.

Claude's eval hill-climbing process, where each round applies one change and reruns the full eval, says to hold a round's score until every case has landed. A partial read can show a sign that flips when the batch finishes, so an apparent gain at case 35 may be a loss at case 80. If a number has to be shared mid-run, it is flagged as `N/total`, the count of landed cases over the full count. The developer can send the interim average labelled `35/80` and report the round's score once all 80 are in.